**Q: Ran the offset self-check in Claude for Manufacturing onboarding and two systems disagree by a whole hour on the same event. What does that point to?**

The plugin's `time-config.md` gives two readings. A whole-hour offset means a timezone declaration is wrong, or a naive data source (one whose timestamps carry no zone) was assigned the wrong zone. The response is to re-ask the Part 1 clock questions, about timezone and bare timestamps, for the system in question.

If the whole-hour offset matches a DST (daylight saving time) transition, a system is either recording standard time year-round or converting inconsistently. In that case Claude records the skew and flags it, and the problem recurs twice a year.